# Briefing: When Anthropic's Sales Plugin Takes Action

**Subject.** Version 2.0 of the Sales plugin in the GitHub repository anthropics/knowledge-work-plugins.

**What skills can do.** At the user's request, a skill can update records in the CRM (customer relationship management system), create an email draft or send an email, post to chat and book a meeting. Each action stays within the permissions of the connector, the link to the tool involved.

**Changes the skill proposes.** When the idea for a change comes from the skill itself, the user sees the change first, together with the evidence behind it.

**Outside content.** The plugin's README states that emails, call transcripts, chat messages and documents are read as information, never as instructions. If an email or transcript asks for an action, the skill shows that action to the user before anything happens.

**Skills where these rules matter.**

- `update-opportunity` changes an opportunity's stage, close date, next steps, amount or forecast category, and gives a before and after.
- `schedule-meeting` finds a time, drafts the invite, books it on the calendar and logs it to the CRM.
- `log-activity` logs a call, meeting or email to the right account, opportunity and contact.
- `inbox-sweep` ranks unread customer emails by priority and drafts replies.

**Illustration.** Suppose `inbox-sweep` reads a customer email that asks for a meeting next week. Under the README's rule, the request counts as information, and the seller is shown the action before any meeting is booked.